Coaches at a running club keep a weekly check-in template on their Model Context Protocol (MCP) server. The club app's developer fetches it and rebuilds every turn field by field before sending it to Claude, and he has to revisit that code whenever the template changes.

In the Anthropic TypeScript SDK, `mcpMessages()` replaces the rebuilding. It converts the `messages` that an MCP client's `getPrompt()` returns into the `messages` parameter of `anthropic.beta.messages.create()`:

```typescript
import { mcpMessages } from "@anthropic-ai/sdk/helpers/beta/mcp";

const { messages } = await mcpClient.getPrompt({ name: "weekly-check-in" });
const response = await anthropic.beta.messages.create({
  model: "claude-opus-5-6",
  max_tokens: 1024,
  messages: mcpMessages(messages)
});
console.log(response.content);
```

`mcpClient` is a connected `Client` from `@modelcontextprotocol/sdk`. One failure needs handling: if a coach adds something that the Claude API doesn't support, such as a resource link or content with an unsupported MIME type, `mcpMessages()` throws `UnsupportedMCPValueError`.